# Field reference: the `environment_variable` vault credential

Claude Managed Agents uses this credential type to hand an API key to sandbox code through an environment variable. The variable contains an opaque placeholder, which Anthropic replaces with the real key at egress. Self-hosted sandboxes are not supported.

| Field | Position | Meaning |
|---|---|---|
| `display_name` | Top level | Label for the credential |
| `type` | In `auth` | `"environment_variable"` |
| `secret_name` | In `auth` | Name of the variable, such as `NOTION_API_KEY` |
| `secret_value` | In `auth` | The real key |
| `networking` | In `auth` | Holds `allowed_hosts` when its `type` is `"limited"` |
| `injection_location` | In `auth`, optional | `{header: bool, body: bool}` |

## How the scoping fields relate

`networking` and `injection_location` are siblings that answer separate questions. `networking.allowed_hosts` answers "to which hosts?", and `injection_location` answers "in which part of the request?". Changing one does not alter the other, and the location setting is shared by all the allowed hosts.

## Choosing a location

Most services look for an API key in a request header, so `{"header": true}` on a new credential usually suffices and is the narrower configuration. The body is the broader exposure surface, since bodies are often assembled from whatever content the agent is working with.

## What responses contain

Although `injection_location` is optional on input, a response always carries both of its fields with resolved values. A credential created with only `{"header": true}` therefore comes back with:

```json
"injection_location": { "header": true, "body": false }
```

Reading those two values is the direct way to confirm what a create or update actually set.